**I figured OpenTelemetry spans from a Claude SDK get relayed through Anthropic to our configured destination, like the API's spans. Right?**

No, the two kinds of span travel by different routes.

Spans that a Claude SDK produces go directly from your environment to your exporter. Anthropic doesn't relay them.

Spans that the Claude API emits, one for each model request and each tool use that it runs, are sent by Anthropic to a *destination* configured for your organization. A destination holds your observability platform's OTLP endpoint and how to authenticate with it, and an admin adds it, for example in the Claude Console. So if SDK spans go missing, look at your exporter, and if API spans go missing, look at the destination.